**Starting an agent session on top of a codebase (Managed Agents, Ruby)**

A coding job needs its repository mounted in the session where the agent runs. In the beta Claude Managed Agents API, Ruby code arranges this at session creation by describing the repository in a four-key hash: the resource type, the GitHub URL, the mount path and a token. That hash is a `github_repository` resource, and it goes in the `resources` array passed to `client.beta.sessions.create` along with the IDs of an existing agent and environment.

```ruby
repo = {type: "github_repository", url: "https://github.com/org/repo",
        mount_path: "/workspace/repo", authorization_token: "ghp_your_github_token"}

session = client.beta.sessions.create(
  agent: agent.id,
  environment_id: environment.id,
  async_tools: {type: "enabled"},
  resources: [repo]
)
```